**Teaching Claude Code to use a connected service well**

Having tools for a database or for Slack is one part of the job, and knowing the team's schema, query patterns, or message formatting rules is another. Claude Code covers the two parts with two features. The tools come from MCP, its protocol for external services. The know-how comes from a skill, for instance one describing the schema and typical queries, or a `/post-to-slack` workflow that applies the formatting rules.